A freelance illustrator keeps a bookmark to claude.ai/design and has built client mockups there for months. She has heard the site is going away and wonders whether she must stop using it today.

She doesn't have to stop yet. Claude Design now lives in Claude, and the standalone Claude Design site at claude.ai/design will close on December 14, 2026. She can keep using the standalone version until that date.

What she needs to do is move or download her projects before then. Moving a project turns it into an artifact in Claude, found on the Artifacts page. Only a project's owner can move it individually, and afterward the standalone copy is read-only for everyone, which can't be undone. The review shown before a move also lets her download a copy as a .zip file.